**Q: Can I pick which model reads my contracts in the Claude for Healthcare contracts skill, and which one should I pick?**

Yes. The contracts skill (Contract Reasoning) in Anthropic's Claude for Healthcare plugin extracts cited findings from each document in reading passes called the sweep, and those passes accept a model override through `--model` on the sweep. The skill's README advises defaulting to the strongest model you have for extraction. Switching models does not loosen or tighten citation checking, because the citation gate is identical for every model: a quote that isn't in the document is refused, whatever wrote it.